Hundreds of contributors and thousands of code reviews is the scale that founder Zach Lloyd gave, in an article dated August 26, 2026, for the open-source repository his company manages with self-improving agents. Three kinds of agent work there, for spec-writing, review and triage, and each has its own loop that turns human feedback into updates to its skill file. The company running this pattern across its whole repo is Warp.